**Anthropic PHP SDK 0.5.0: breaking changes**

Version 0.5.0 of the Anthropic PHP SDK (`anthropic-sdk-php`), dated 2026-01-30, contained two breaking changes. First, the special flag type `omittable` was replaced with plain `null`. Second, all class properties switched to camel casing. Code written for version 0.4.0 or earlier needs to be checked for both changes when it is upgraded to 0.5.0 or later.